The workflow patterns reference of the skill-creator skill in Anthropic's anthropics/financial-services repository gives this example of a conditional workflow, a pattern that guides Claude through decision points:

```markdown
1. Determine the modification type:
   **Creating new content?** → Follow "Creation workflow" below
   **Editing existing content?** → Follow "Editing workflow" below

2. Creation workflow: [steps]
3. Editing workflow: [steps]
```

Step 1 is the decision: it determines the modification type and points to one of two branches. The steps for each branch then appear below as a numbered item of their own.